**Background commands run until they finish, right? So I can leave `timeout` off my eval call?**

*My eval takes about 90 minutes per round in `/claude-api hillclimb`, and I assumed time limits only matter for foreground commands.*

That assumption could cut your run short. A background `Bash` command launched with no `timeout` may be stopped after 30 minutes, a third of the way into your eval. Set a value in milliseconds that covers the whole run. The normal maximum is 7200000 ms, which is two hours, so 90 minutes fits:

```
run_in_background: true
timeout: 7200000
```

Should the eval runner still be stopped at its limit, launch the same command again. Its resume is idempotent, so it continues from where it was cut off.